An analyst preparing a first report on a company in a sector where takeovers almost never happen wonders whether she must still dig up past buyouts to finish the valuation. Under Task 3 (Valuation Analysis) of the initiating-coverage skill in Anthropic's anthropics/financial-services repository, she does not have to.

Step 4 of that workflow is precedent transactions analysis, which values a company from the multiples paid in earlier mergers and acquisitions (M&A). The step is labeled optional, with the note "Only if M&A is relevant for this sector/company." The task's output list likewise includes precedent transactions only if applicable.

Skipping Step 4 still leaves a valuation that meets the workflow's overall quality check, which asks for at least two methods, with discounted cash flow (DCF) and comparable companies as the minimum. If deals are relevant to the sector or company, Step 4 is done.